**Pre-deployment checklist: Composer packages and credentials for Claude in PHP**

Work through the items that match the platform on which the application calls Claude.

**Every platform.** The official Anthropic SDK for PHP is the package `anthropic-ai/sdk`. Install it together with Guzzle:

```bash
composer require "anthropic-ai/sdk" "guzzlehttp/guzzle"
```

**Amazon Bedrock.** Confirm that `aws/aws-sdk-php` is installed. `MantleClient`, the client for the Messages-API Bedrock endpoint, reads AWS credentials from the environment and depends on that package to do so.

```bash
composer require aws/aws-sdk-php
```

```php
use Anthropic\Bedrock\MantleClient;

$client = new MantleClient(awsRegion: 'us-east-1');
```

Check the SDK version constraint against the model as well. Releases from 1.0.0 onward send API version `2026-10-21`, and Bedrock accepts that version only for Claude 4.7 and later. An older model on Bedrock needs the 0.x line:

```bash
composer require "anthropic-ai/sdk:^0.61"
```

**Google Vertex AI.** Confirm that `composer require google/auth` has been run. Search the code for `new Vertex\Client`, which cannot work because the constructor is private. The factory method takes its place:

```php
use Anthropic\Vertex;

$client = Vertex\Client::fromEnvironment(region: 'global', projectId: 'my-project-id');
```

**Microsoft Foundry.** Confirm that `ANTHROPIC_FOUNDRY_API_KEY` is set in the target environment, since the client reads its key from that variable. This constructor is private too, and `fromEnvironment()` must receive either `baseUrl` or `resource`.

```php
use Anthropic\Foundry;

$client = Foundry\Client::fromEnvironment(
    baseUrl: 'https://<resource>.services.ai.azure.com/anthropic/v1',
);
```